Holding only a revision number copied from a chat message, a developer on a greenhouse-monitoring product tries to pull up that revision of the agent's watering instructions. Her helper function takes one argument, and she cannot build a working URL from it.

A second value is missing. The instructions are a custom skill, an instruction package uploaded for Claude Managed Agents, and in Claude Platform's Skills API a version sits under its skill. The path for a single version therefore needs both the skill ID and the version:

```
GET    /v1/skills/{id}/versions/{version}    Get Version
DELETE /v1/skills/{id}/versions/{version}    Delete Version
```

`GET` fetches that version and `DELETE` removes it. Her helper should accept `id` and `version` together. If the skill ID is unknown, `GET /v1/skills` lists the skills, and `GET /v1/skills/{id}/versions` lists the versions of the one she picks.